**I assume the layout of the new Claude Code desktop app is fixed, with chat in one spot and the terminal in another. Is that so?**

It isn't fixed. In the Claude Code desktop app as redesigned in April 2026, every pane is drag-and-drop. You can take the terminal, the preview, the diff viewer and the chat and arrange them in whatever grid matches how you work. Anthropic listed this drag-and-drop layout for arranging the workspace among the main features of the redesign, together with the session sidebar and the integrated terminal and file editor.